`enforcement_status` and `enforcement_actions`, the enforcement fields of a Claude API user profile, depend on the betas a request carries. With `user-profiles-2026-09-04` or an earlier user profiles beta in the `anthropic-beta` header, the response leaves both fields out. In that same kind of request, listing profiles with the `enforcement_status[]` filter returns a `400`. Removing that beta from your requests brings the fields back.